**Timeline of a run through `inspection-to-capa`**

The `inspection-to-capa` skill in the Claude for Manufacturing plugin sets out the following order of events for Claude.

**Step 1.** An inspection result or a suspect lot opens the chain. The finding may be a customer complaint, an operator report, an inspection export or an inspector's notes, and it may be pasted, given in conversation or read through Microsoft 365.

**Step 2.** The nonconformance report (NCR) is written. The chain then pauses at Gate 1, the first approval gate.

**Step 3, at the same moment as step 2.** History is searched for the same problem. Nobody has to request this, and the Gate 1 pause does not delay it, because the search belongs to the NCR. The skill explains that detection is the only moment anyone is looking. Whether the earlier fix held is, in its words, "the highest-value single line in this chain": a problem that returns after a closed CAPA (corrective action) differs materially from a first occurrence and changes what happens next.

**Step 4.** Prior tickets, inspection data and production history are read together on one zone-aware timeline. Clock verification comes before correlation. If alignment cannot be verified, Claude is to refuse to correlate and to say which conclusions survive regardless.

**Step 5.** Candidate causal chains are proposed in ranked order.

**Step 6.** The 8D, a report in eight disciplines numbered D1 to D8, is drafted. Evidence populates D1 to D5 and D7. The remaining two, D6 and D8, depend on a real-world outcome and a human signature, so they stay as empty structured placeholders.

**Step 7.** The customer-facing pack is produced with a redaction pass, and Gate 2 follows.